**Q: Skills are supposed to be concise, so I cut every sample from mine. Was that right?**

Not if the quality of the output depends on seeing samples. Concision in an Agent Skill's `SKILL.md` matters, but where examples drive quality, include input/output pairs just as you would in regular prompting. Examples convey the desired style and level of detail to Claude more clearly than descriptions alone. A pair can be short, like this one from a commit-message Skill:

````markdown
Input: Added user authentication with JWT tokens
Output:
```
feat(auth): implement JWT-based authentication

Add login endpoint and token validation middleware
```
````

Those few lines show the prefix, the length of the subject line and the amount of detail in the body. Restore pairs like this wherever style and depth are what you need to get across.